**Install, set the region, pick the `us.` ID: Python and TypeScript**

US regional access to Claude Opus 4.6 on Bedrock's `bedrock-runtime` endpoint begins with an SDK that predates API version `2026-10-21`, which this model doesn't support there: `pip install -U "anthropic[bedrock]<2"` or `npm install @anthropic-ai/bedrock-sdk@0`. The request names the regional ID:

```typescript
import AnthropicBedrock from "@anthropic-ai/bedrock-sdk";

const client = new AnthropicBedrock({ awsRegion: "us-west-2" });

const message = await client.messages.create({
  model: "us.anthropic.claude-opus-4-6-v1",
  max_tokens: 256,
  messages: [{ role: "user", content: "Hello, world" }]
});
```

Python passes the same `model` value to `client.messages.create`, on a client imported from `anthropic` and created as `AnthropicBedrock(aws_region="us-west-2")`.